A developer building a coaching tool for language teachers wants her server to receive the sound, picture and spoken text of a Zoom lesson while it is still happening. A recording fetched afterward would come too late for her feature.

In the partner-built Zoom plugin for Claude, the `zoom-general` skill names this use case Real-Time Media Streams. It accesses live audio, video and transcripts via WebSocket, which is a persistent connection. The skills needed are `zoom-rtms` plus `zoom-webhooks`, and neither is marked optional.

The pairing differs from the one for stored material. Downloading recordings and getting transcripts is a separate use case that uses `zoom-webhooks` plus `zoom-rest-api`. Because she needs live data, she follows the streaming row and reads its linked guide, `use-cases/real-time-media-streams.md`. The plugin is published in Anthropic's knowledge-work-plugins GitHub repository.